**Artifact creation by MIME type in the Claude API**

An organization can check which kinds of artifacts its members created on a given day through the Claude API's Analytics group. The activity is split by MIME type, with 8 canonical values including `other`. The response is the full set of non-empty buckets, not a ranked or paginated list. This data comes from the Get Artifact Activity endpoint:

```http
GET /v1/organizations/analytics/artifacts
```